# Worked Example: Reading Web Search, Web Fetch, Workspace and Batches Updates

Suppose a `ClaudeOrganizationSettingsUpdated` activity from the Compliance API (`GET /v1/compliance/activities`) contains the following `updates` array, where `current_value` is the state after a change and `previous_value` the state before it.

```json
[
  {
    "type": "web_search_api_settings",
    "current_value": {
      "is_enabled": true,
      "domain_filters": {
        "allowed_domains": ["example.com"],
        "blocked_domains": null
      }
    }
  },
  {
    "type": "default_workspace_settings",
    "previous_value": { "enable_api_keys": true },
    "current_value": { "enable_api_keys": false }
  },
  {
    "type": "batches_download_ui_visibility",
    "previous_value": "all",
    "current_value": "none"
  }
]
```

The first entry reports the organization's web search API setting. Its boolean `is_enabled` is true after the change. The `domain_filters` object, which can also be null, holds optional `allowed_domains` and `blocked_domains` string arrays, and these filters are shared by the web_search and web_fetch tools. A change to the web fetch API setting itself would be a different entry, of type `web_fetch_api_settings`, whose before and after values are objects or null.

The second entry concerns the default workspace setting. Its value object has an optional boolean named `enable_api_keys`, with a default of `true`; here it moved from true to false.

The third entry shows the batches download UI visibility going from `"all"` to `"none"`. The remaining possible strings are `"selected"` and `"unspecified"`, and the value may be null. No workspace IDs appear in this entry. Those are reported by `batches_download_ui_enabled_workspace_ids`, which lists the workspaces enabled for the batches download UI as an array of strings.